**Helping Claude call the GitLab API in Claude Tag**

The GitLab connector in Claude Tag functions on its own, with nothing else installed. An admin who also wants Claude to have knowledge of how to call GitLab's API can check the plugin marketplace, which may or may not offer something for GitLab. Where it does, the add-on to pair with the connector is the GitLab plugin, added from Claude Tag's **Skills and plugins** tab.